Three things about a vault credential can be edited through the Claude API: how it authenticates, what people see it called, and the metadata attached to it. New authentication settings go in `auth`. A new label for humans, between 1 and 255 characters long, goes in `display_name`. A metadata patch goes in `metadata`. None of the three is required, so a request can send just two of them:

```json
{
  "display_name": "Example credential",
  "metadata": {"environment": "production"}
}
```

These are the body parameters of the beta Update a Credential endpoint, `POST /v1/vaults/{vault_id}/credentials/{credential_id}`.